An `INVALID_JSON` error result is the reply to a streamed Claude API tool call whose parsed input failed the application's validation. In a Python manual loop, the tool is skipped and a `tool_result` is added that carries the block's `id` as `tool_use_id` and sets `"is_error": True`. Its content is a JSON string that maps `INVALID_JSON` to the rejected arguments, which are themselves serialized with `json.dumps`.

```python
tool_results.append({"type": "tool_result", "tool_use_id": block.id, "is_error": True,
                     "content": json.dumps({"INVALID_JSON": json.dumps(args)})})
continue
```